How often pauses occur decides the caching strategy on Claude Sonnet 5.5 and Claude Opus 5.5. With a pause over 5 minutes before each turn and few beyond an hour, refresh calls lost to the 1-hour prompt cache, by a few percent at 6 minutes and over 50% at 45 minutes. With just 1 or 2 gaps in 20 between 5 minutes and an hour, none longer than about half an hour, they saved 8% to 16% on Sonnet 5.5 and 8% to 13% on Opus 5.5 at default effort. That case calls for keep-alive requests on the 5-minute cache.